An internal IT helpdesk bot at a manufacturing firm must reach Claude through Microsoft Foundry, where the firm runs its other models. The bot is a .NET application, and its developer wants to avoid pasting credentials into the source code.

The Anthropic C# SDK supports Microsoft Foundry through a separate NuGet package, `Anthropic.Foundry`. The client class in that package is `AnthropicFoundryClient`. It works with either of two kinds of credentials:

* `DefaultAnthropicFoundryCredentials.FromEnv()`, which draws on the environment.
* Explicit credentials that the application supplies itself.

Since the helpdesk developer wants credentials kept out of the code, the fit is to install `Anthropic.Foundry` and use `AnthropicFoundryClient` with `DefaultAnthropicFoundryCredentials.FromEnv()`. Explicit credentials remain an option if the bot later obtains them by some other route.